**Deployment identifiers by mode**

Deployment identifiers are the values to write down after creating an MCP tunnel (research preview on Claude Platform) and before running the tunnel stack in your network.

| Mode | Values |
| --- | --- |
| Both | Tunnel ID (`tnl_...`) and tunnel domain, from the tunnel detail page |
| With programmatic access | Federation rule ID (`fdrl_...`) and organization ID, a UUID shown at `platform.claude.com/settings/organization` |
| Without programmatic access | Tunnel token (a secret) and a CA certificate you generate and register on the tunnel |